The `domain` of an MCP tunnel is its Anthropic-assigned hostname, reported in the `BetaOrganizationTunnel` object of the Claude Admin API (beta). Each value is globally unique and is never reused. Archiving does not release it: after a call to the deprecated Archive Tunnel endpoint, the hostname is retired and is never re-allocated. A value such as `a1b2c3d4.tunnel.anthropic.com` therefore identifies a single tunnel.